Gustavo runs a food truck and bought a Claude subscription through Claude for iOS. He wants that payment returned and no bill next month. These are two separate jobs.

Apple handles the refund, since it processed the App Store payment:

1. Sign in at reportaproblem.apple.com with the Apple Account used to buy the subscription.
2. Tap or click "I'd like to," then choose "Request a refund."
3. Pick the reason and click "Next."
4. Select the Claude subscription and click "Submit."

Apple reviews the request, decides at its own discretion and notifies him. Gustavo can return to reportaproblem.apple.com at any time to see the status.

The second job is easy to miss: requesting a refund doesn't cancel the subscription. To avoid future charges, Gustavo must also cancel it.